**Scope of the latency multi-agent notebook**

"Multi-agent teams under latency pressure and budgets" in the Claude Cookbook offers its Python code as a starting point for your own experiments with latency incentives, which are ways of making time matter to agents through a time-matters sentence or a budget on a shared clock. It defaults to `claude-fable-5-1`. The orchestration underneath, in which a lead agent spawns helpers, follows a separate notebook, Async multi-agent orchestration. That one is the place to learn the message hub, messaging tools, spawn tools and agent loop.